A freelance web developer has built video calling pages for a tutoring business in plain browser JavaScript. A new client wants the same feature inside a framework that can render pages on the server, and she wonders whether Zoom's calling code can be loaded there like any other library.

The Zoom plugin, a partner-built plugin in Anthropic's knowledge-work-plugins repository, covers this in the framework-integrations guide of its video-sdk skill. The guide states that the Zoom Video SDK for web, the `@zoom/videosdk` package, must run client-side, meaning in the user's browser. It adds that all frameworks need to handle this.

How she handles it depends on the framework. The guide lists `'use client'` or `dynamic(..., { ssr: false })` for Next.js, a `.client.ts` plugin or `<ClientOnly>` for Nuxt 3, and no special handling for a Vue SPA (single-page application).